A developer at an online shop has been pasting order status data into every prompt for his Claude-based customer assistant. The data changes constantly, and most conversations never touch orders at all. He wants the model to look things up only when a customer's question calls for it.

In MCP (Model Context Protocol), that job belongs to a tool. MCP offers both resources, which are data the application includes directly in prompts, and tools, which the model reaches through tool calls. Tools are the better choice for dynamic operations, or when the AI needs to decide whether to access certain information based on the conversation context. His order lookup is both.

He should expose the lookup as a tool on his MCP server. His rarely changing, often cited returns policy still fits a resource, since resources suit static or semi-static, frequently referenced content.